**A delete that has begun on External Storage**

Once a delete begins removing a bucket's External Storage registration in the Claude API (a beta feature), there is no way to reverse it. No Workspace can attach the storage any longer, and sending another delete completes the removal. This state is visible on storage whose `status.type` is `draining`, the status in which no Workspace has the storage attached: the `removal_started` field, false by default, reads true.